Halfway through building a season's worth of match statistics, an esports tournament site receives a reply from Claude with the job visibly unfinished. The site's code logs a failure and starts the entire task over.

The reply's stop reason deserves a look first. Agent Skills, which run through the code execution tool in the Claude Messages API, might perform operations that take more than one request. A stop reason of `pause_turn` means the API paused a long-running Skill operation, and Claude can continue its turn from there.

To resume, the site passes the response back as-is in a subsequent request. In the Python SDK, that means appending `{"role": "assistant", "content": response.content}` to `messages`. The same request must carry `response.container.id` as the `id` in its `container` object, next to the Skills. Omitting the ID starts a new container, and files from earlier in the turn are lost.